**Tool reference: Teamtailor plugin in the Claude marketplace**

The Teamtailor plugin lets a Claude user chat with recruitment data held in Teamtailor, namely jobs, candidates, pipelines and todos. It relies on the Teamtailor account that the user already has and stays within that user's permissions. Its marketplace listing names 24 tools, which are grouped here by the kind of record that each name refers to.

**Candidates, comments and tags.** Six tools cover candidates and their comments: `create_candidate`, `get_candidate`, `list_candidates`, `add_candidate_to_job`, `add_candidate_comment` and `list_comments`. Tagging has one tool, `add_tag`.

**Applications.** The two application tools are `get_application` and `list_applications`.

**Jobs.** A job and its pipeline are retrieved with `get_job` and `get_job_pipeline`. Three further tools add material to a job: `add_job_question`, `add_job_skill_or_trait` and `add_job_interview_kit`.

**Questions.** Screening questions have their own set, made up of `create_question`, `get_question` and `archive_question`.

**Todos.** A todo is handled with `create_todo`, `complete_todo` and `delete_todo`.

**Meetings.** The plugin retrieves a meeting with `get_meeting_event` and its transcript with `get_meeting_event_transcript`.

**Account structure.** Custom fields and departments are listed with `list_custom_fields` and `list_departments`.

The tool names follow a consistent pattern, in which a verb such as get, list, add or create comes first and the type of record follows it.